**Briefing: How Edits Are Reviewed in Claude for Microsoft 365**

**Subject.** Claude for Microsoft 365 is the Anthropic product that runs Claude inside Excel, PowerPoint, Word, and Outlook. This briefing covers how its changes reach a file or a recipient.

**Anthropic's position.** The company says every edit is reviewable, and it tells users: "Nothing goes out or gets saved until you say so."

**Review mechanisms by app.** Anthropic names three:

- In Word, edits appear as tracked changes. Claude for Word also responds to comment threads and uses company styles when it updates content.
- In Excel, edits are shown through highlighted cells.
- In Outlook, drafts wait for the user.

**Sending email.** Claude for Outlook can triage an inbox in one prompt, draft replies, and find time across calendars, but sending is left to the person. A drafted reply or calendar invite opens in Outlook's native compose form and goes nowhere until the user clicks send.

**Scope of an edit.** One section can be edited without disturbing the rest. Claude inherits four kinds of existing formatting: heading styles, slide masters, formula conventions, and numbering. When it drafts in Word from a brief, a dataset, or a thread, the new sections use the user's heading styles, tables are populated in place, and the document's numbering is kept intact.